**One hard question, then a slow session**

A homework help chat runs Claude Sonnet 5.5 at `low` effort to stay responsive. When a student posts a difficult proof, the app raises the level for it. The developer notices that later small talk is also slower, as if the boost never wore off.

It did not. The app uses per-message effort, a beta Claude API feature that changes how much the model thinks partway through a conversation while keeping the prompt cache. On Claude Sonnet 5.5, such a change applies to every later turn until another change replaces it.

The app needs two changes around the hard problem:

1. Add a change to `high` before the student's proof question.
2. After Claude answers, add a change back to `low`.

Both changes need adaptive thinking; with the `between_tools` thinking setting they return a 400 error.